Claude Haiku 4.5 is absent from the models supported for threshold compaction (automatic summarization at a token trigger) through the Messages API. It does get compaction by another route on three platforms: the Claude API, Claude Platform on AWS, and Claude Models on Google Cloud (Anthropic managed). On each, the platform's Messages API model set together with Claude Haiku 4.5 makes up the list for beta compaction in Managed Agents.